Neither party in the path promises availability. Cloudflare, which provides the network transport as a third party, commits to none for that transport. Anthropic offers the feature "as-is", without uptime, support, or continuity commitments, and can change or end it at any time. Those terms come with research-preview status on the Claude API, and they apply to MCP tunnels on Claude Platform, which link a workspace to private Model Context Protocol servers. The access request form is at https://claude.com/form/mcp-tunnels.